**Questions About Claude Academy's AI Fluency for Scientists (Beta)**

**I have never used AI. Can I take it?**
Yes. The course requires no AI experience and is meant for working life scientists in bench, computational or clinical roles.

**How is it organized?**
It has 40 short lessons of 2 to 7 minutes each, about 3 hours in all. Most of them are exercises you carry out in Claude. No completion badge is offered.

**What will I be able to do afterward?**
You will be able to get help with analysis of sensitive data while keeping the data unshared, ask for answers that show their code, assumptions and sources so you can check them, and delegate a whole workflow while testing whether the outcome can be trusted.

**What will I have built?**
The course lists three things: a workspace where Claude already knows your research, an agent that reports weekly on new papers in your field, and a benchmark of five tasks for judging whether a new model does your work better.

**The course covers skills. Must I plan one in advance?**
No. A skill is a set of written instructions that Claude opens when a job matches it, and there are two routes to one. You can tell Claude upfront what it should do, or you can complete the work and then ask Claude to turn it into a skill. The scoping exercise uses the upfront route.

**Can I start a skill myself?**
You can optionally give it a trigger, a slash command or short phrase that runs it whenever you want. Ask Claude for a short trigger and have it state exactly what to type.